Threads Insights - Automations.app, a Threads analytics plugin in the Claude marketplace, carries the developer tier Verified. In the marketplace, Verified plugins come from developers whose identity Anthropic has verified, and the developer in this case is Automations.app. The plugin's listing places it in two categories, which are Marketing and Websites.